The prototype of a price-comparison tool lets Claude pull in product pages by address, and it runs well on the first-party Claude API. Now the team plans to port it to Google Cloud Vertex AI.

Before writing code for Vertex AI, Amazon Bedrock, Microsoft Foundry or Claude Platform on AWS, check that each feature the code relies on is available on that platform. Here the check finds a gap: the server-side web fetch tool is not supported on Vertex AI. It is unsupported on Bedrock as well.

An unsupported feature leaves two options. The team can use the first-party Claude API, where web fetch is generally available, or take a different approach that does without the feature, such as having the application download the pages itself and include their text in the request.